# Code review: a Claude Desktop config for example MCP App servers

A teammate proposed this `claude_desktop_config.json` as a long-lived setup for studying MCP Apps, the interactive UI that an MCP server renders in a Claude conversation. The description adds: "We'll also use it to test app tools."

```json
{
  "mcpServers": {
    "map": {
      "command": "npx",
      "args": ["-y", "@modelcontextprotocol/server-map", "--stdio"]
    },
    "sheet-music": {
      "command": "npx",
      "args": ["-y", "@modelcontextprotocol/server-sheet-music", "--stdio"]
    }
  }
}
```

**Shape: approved.** Each entry sits under `mcpServers`, uses `npx` as the command, and passes `-y`, the package name and `--stdio`. The same form works for `@modelcontextprotocol/server-customer-segmentation` and `@modelcontextprotocol/server-shadertoy`.

**Versions: change requested.** Without a version, `npx` pulls the latest published release each time. These entries are meant to stay, so pin both. For Map, the line becomes:

```json
"args": ["-y", "@modelcontextprotocol/server-map@2.0.1", "--stdio"]
```

**Test plan: change requested.** App tools, which let Claude change what the app shows, need a connector backed by a remote server, and Claude Desktop runs these examples as local servers. Entry points and embedded websites have the same requirement. Test all three with our own server instead, added to Claude as a custom connector. If that server runs on a developer's machine, expose it through a tunnel before adding it. Also confirm that our organization has access, since these capabilities aren't available everywhere.

**Setup notes: please add.** A newcomer installs Claude Desktop, signs in, opens **Settings > Developer**, clicks **Edit Config**, and adds the entries. Saving is followed by a restart of the desktop app, which connects the servers.